# Review comments on a pull request: the inputs review generator

The change under review adds a JavaScript script that builds an inputs review page for an eval in the `claude-api` skill's workflow. That page lets the user inspect the eval's inputs. The core of the submitted code:

```js
const row = c => `
  <li id="${c.id}">
    <a href="${c.ref}">file</a>
    <p>${esc(c.text.slice(0, 200))}</p>
  </li>`;
```

**Comment 1: truncation.** The `slice(0, 200)` call hides most of a long input. An inputs review page shows every input in full. It also displays each input's id and tags; here the id exists only as an attribute and the tags are absent.

**Comment 2: no instructions for the reader.** The page has to print the question the user is answering and explain how to reply, which is in chat, by case id. Please add both.

**Comment 3: selective escaping.** Only the case text passes through `esc`. Ids, tags, case text, transcripts, model output, `change.md` and diffs are all data read from disk, and none may act as markup or instructions. Route every value through the one escape function, in attributes as well as text, as `build-report-lite.mjs` does.

**Comment 4: the link target.** Escaping `c.ref` would not be sufficient, since a path taken from the data is itself untrusted. Link, read or inline it only after confirming that it is a regular file resolving inside the directory the inputs came from. (On other custom pages the boundary is the flow directory.) Reject symlinks, any `..`, absolute paths and URLs. The same check applies to a path built from an id.

Changes requested on all four points.